A freelance developer has written three Python functions for a client's appointment bot, yet Claude only ever asks for the one that reports the time. He starts wondering whether each function needs its own separate conversation.

One conversation is enough. With Claude tool use, the `tools` list tells Claude about every tool it can use during the conversation, so all of the tool schemas go into that list together. A schema is the description of a tool that Claude receives. The Claude Academy course on Claude with Google Cloud's Vertex AI makes this change inside its `run_conversation` function, using the course's own `chat` function:

```python
response = chat(messages, tools=[
    get_current_datetime_schema,
    add_duration_to_datetime_schema,
    set_reminder_schema
])
```

The developer should check his own list for the two missing schemas. Each tool also needs a matching case in the code that executes Claude's requests.